**How to archive a Managed Agents session on Amazon Bedrock**

When an application needs to archive one of its Managed Agents sessions on Amazon Bedrock, it sends a POST request to that session's path with `/archive` appended. For the session `sesn_011CZkZAtmR3yMPDzynEDxu7`, the request line reads:

```
POST /anthropic/v1/sessions/sesn_011CZkZAtmR3yMPDzynEDxu7/archive
```

This operation belongs to the beta part of the Claude API and is called Archive Session. Its general form is `POST /anthropic/v1/sessions/{session_id}/archive`.